When the memory store handed to a dream is bigger than the pipeline's size limit, the job fails with `input_memory_store_too_large` in `error.type`. That failure concerns the one input store. A separate failure concerns the whole organization: the dream pipeline provisions working storage, and if the organization reaches its cap on memory stores during that step, the reported value is `memory_store_org_limit_exceeded`. Both apply to dreams in Claude Managed Agents (research preview), the asynchronous jobs that reorganize an agent's memory using past session transcripts.